Exactly one parent field is allowed when adding to the bottom-of-page thread in Confluence Cloud. The five options are `pageId`, `blogPostId`, `parentCommentId`, `attachmentId` and `customContentId`, and the chosen one goes alongside `body` in a call to `POST /api/v2/footer-comments`. To edit the comment later, read its version, add one, and send that number with the new body in a `PUT`. To see replies, request `GET /api/v2/footer-comments/{id}/children`. These footer comment rules come from the confluence-api skill's reference in Anthropic's claude-tag-plugins repository.

```
PUT /api/v2/footer-comments/{id}
{"version":{"number":<version you read + 1>},"body":{...}}
```